Before folding a subagent into the main agent, a team needs to know that every chain involving it is covered by a baseline eval task running the chain from start to finish and grading the end. Subagents that share a tool with it need the same check. Anthropic's single-agent-loop-kit lists those chains with its `chain_coverage.py` script, invoked once per subagent:

```bash
python3 <skill folder>/scripts/chain_coverage.py <traces file> .claude/hillclimb/<flow> baseline --exclude <router> --agent <name>
```